**Can I tell when a Claude Tag domain entry last changed, and what are the extra fields?**

*Building a small report. The response has more in it than I sent.*

`updated_at` holds the time of the last change, and `created_at` holds the time the entry was added; both are RFC 3339 timestamps. Responses from the Claude Tag API (beta, Claude Enterprise organizations only) also carry `read_only`, a boolean that is `true` for a read-only entry. Inside `match` you'll see `condition`, an additional condition on the request written in Common Expression Language (CEL). When the entry has none, `match.condition` is `null`. Your report can display it, but the API offers no way to set it.